**Subagent depth, concurrency and results in the Claude Agent SDK for TypeScript**

A subagent is an agent to which a session hands part of its work through the Agent tool. When a subagent starts another subagent, the agents form a tree, which has a depth (levels of nesting) and a width (agents running at the same moment). Release 0.3.217 of the Claude Agent SDK for TypeScript set limits on both.

Depth changed first: the cap dropped from 5 to 1, so subagents no longer spawned nested subagents by default. The environment variable `CLAUDE_CODE_MAX_SUBAGENT_SPAWN_DEPTH` allows deeper nesting. The same release capped concurrently running subagents at a default of 20, and `CLAUDE_CODE_MAX_CONCURRENT_SUBAGENTS` overrides that number. The values below are examples:

```bash
export CLAUDE_CODE_MAX_SUBAGENT_SPAWN_DEPTH=3
export CLAUDE_CODE_MAX_CONCURRENT_SUBAGENTS=10
```

An application that allows nesting may want to reconstruct who started whom. Release 0.3.202 added `parent_agent_id` to subagent session messages so that agent trees of depth 2 or more can be built from metadata persisted on disk.

Two further releases concerned what a subagent returns. In 0.3.207 the Agent tool's structured result gained a published SDK type, `AgentToolCompletedOutput`, which matches the emitted object exactly. In 0.3.212 the Agent tool's output started to include the resolved model in cases where a mid-turn model swap had changed the subagent's model, so a consumer can see which model the subagent ended up on.